A brand manager at a horror-game publisher notices that the shop is all dark reds and blacks, yet the box where players sign in looks like it belongs to another site. He wants registration and forgotten-password screens fixed too. The Xsolla AI Toolkit plugin for Claude has a skill for this, `login-styling`. It applies a custom visual style, theme or brand to the Xsolla Login widget, specifically Login Widget 2.0, `@xsolla/login-sdk`. The screens it covers are sign-in, sign-up and password reset, the three the manager flagged. Its primary path is API-based. The toolkit keeps appearance separate from integration: `login-setup` integrates Xsolla Login as the player identity layer, while `login-styling` is the skill for changing how the widget looks.